A design student has the travel demo from Anthropic's anthropics/commerce-agents repository running on his laptop. He has no API key yet and wonders how much of it he can study today, and what he will need once he wants to talk to the agents.

In the ACME Travel example, only chat depends on a key. Browsing the catalog of stays, flights and experiences works without one, and so do the merchant portal's widgets, so he can examine those layouts right away. Chatting with the agents requires `ANTHROPIC_API_KEY`, which can be supplied in either of two places: the `.env` file at the root of the repository, or the environment of the process. When he gets a key, putting `ANTHROPIC_API_KEY` in the repo-root `.env` is enough to meet that requirement before he tries the sample prompts.